An operations coordinator uses Cowork in Claude Desktop to tidy documents in a connected folder. Her task asks before edits, but Claude can't write to the folder. A developer nearby notices that his Claude Code permission prompts no longer offer to always allow an action.

Both trace to `allowManagedPermissionRulesOnly`, which Claude Code's HIPAA settings example in anthropics/claude-code sets. The setting hides the always-allow choices in permission prompts and ignores the allow, ask and deny rules in developers' settings files. The settings file also governs Cowork by default.

In a Cowork (local mode) task that asks before edits, Claude can't write to connected folders until the administrator adds allow rules for those folders. The coordinator's fix is therefore a request to the administrator, naming the folders she has connected.